**My MCP tool calls a slow API. How do I stop the request if the client gives up, and also keep it from hanging forever? I'm on the TypeScript SDK v2.**

Combine two abort signals, as the SDK v2 example in Anthropic's mcp-builder skill does. A tool handler receives a context object, `ctx`, as its second argument, and the example passes `ctx.mcpReq.signal` on to its `apiRequest` helper:

```typescript
const raw = await apiRequest<unknown>("users/search", { q: query, limit, offset }, ctx.mcpReq.signal);
```

Inside the helper, that value is the `signal` parameter. `fetch` receives it merged with a 30-second timeout:

```typescript
signal: AbortSignal.any([signal, AbortSignal.timeout(30_000)])
```

The upstream request then aborts when the client cancels the call or after 30 seconds, whichever happens first.